**I have 40 API keys and two models to report on. Can one query to Claude's usage analytics endpoint handle that, and what logic joins the filters?**

One query can. Each filter in the beta Usage and Cost Analytics API accepts up to 100 values. In a query string, write the filter with brackets and repeat it once per value:

```text
models[]=claude-opus-5-6&models[]=claude-sonnet-5&api_key_ids[]=apikey_01Rj2N8SVvo6BePZj99NhmiT
```

Values of the same filter are combined with OR, and different filters are combined with AND. The string above matches usage on `claude-opus-5-6` or `claude-sonnet-5` that was also authenticated by that key. For your report, repeat `api_key_ids[]` 40 times, and the result covers usage on either model from any of those keys. The `api_key_id` dimension applies only to Claude Console organizations.